**Q: The service already has an API. Why go through an MCP Server when I could call it directly?**

The difference is who writes the tool definitions. To use a service, Claude needs tools, each made of a schema and a function. If you call the service's API directly, you write those definitions yourself. A Model Context Protocol (MCP) server comes with the tool schemas and functions already defined, which saves you that implementation work. With GitHub, for example, the direct route means building tools like `search_issues()` and `create_issue()` on your own server, while a GitHub MCP Server supplies pre-built tools that call GitHub for you.